**Claude Tag: default model for newly connected Slack workspaces**

Claude Tag, through which Claude works in Slack, changed how newly connected workspaces get their model in Claude Code 2.1.282 on September 24, 2026. Such workspaces began to follow the current default model. Before the change, a workspace kept whichever model had been the default at the time it was connected.